Four platforms offered a million tokens of context by default, but just one offered faster output. That was the picture on May 28, 2026: a developer on Microsoft Foundry, Google Cloud, or Amazon Bedrock got the 1M token context window, as did a developer on the Claude API. Only the last of these could use fast mode with the new model, and it was a research preview there. The model in question was Claude Opus 4.8 (`claude-opus-4-8`).